By default, interactive Microsoft Entra ID sign-in for Azure AI Foundry in a third-party (3P) Claude Desktop deployment displays a code that the user enters at `microsoft.com/devicelogin`; that flow is `device-code`. Version 1.19367.0, released 2026-07-07, let administrators pick `browser` instead, which runs an authorization-code (PKCE) sign-in in the system browser. The key that release added for choosing between them is `inferenceFoundryAuthFlow`.